**Q: OAuth app created in the Claude Console, "Sign in with Claude for individuals" selected, terms accepted. What's next?**

Two pieces of work follow for Sign in with Claude (beta). First, add your redirect URIs, the addresses in your app that people are sent back to after signing in, and set up client authentication, which is how your app identifies itself to Claude as the OpenID Connect provider.

Second, add a sign-in button to your app's login page so that people have a way to start signing in with their Claude account. Once those are in place, you move on to testing with up to 10 test users.